Two ways of working with dashboards in Claude left beta at the same time: reusing queries that a data team has approved, and showing a dashboard's results to colleagues who lack access to the data source behind it. Anthropic announced their general availability in the Claude changelog, under the title "Claude Data certified queries and live sharing now generally available". The first capability is named certified queries and the second is named live sharing, and both belong to Claude Data.